**Folder access breaks again after a Claude Code update on macOS**

A background session in agent view (research preview) may start reporting `Operation not permitted` again once Claude Code has updated. Go back to System Settings, open Files and Folders or Full Disk Access under the privacy settings, and see whether a new entry has appeared. When one has, give it access. Such an entry might be labeled with the new version, because macOS can list the program by the path or file name of the `claude` binary, and a file name like `2.1.316` is possible. The entry can also appear simply as Claude Code.